**Scope of Immersive Mode and Camera Mode**

Immersive Mode and Camera Mode are rendering modes of the Zoom Apps SDK Layers API, and they differ in reach. Immersive Mode covers the entire meeting view, all participants see it, and `drawParticipant` can draw any participant. Camera Mode is limited to the user's own camera: `drawParticipant` can draw only that user, and everyone sees the result on that user's feed. The Zoom plugin's Layers API reference lists `drawImage` and `drawWebView` as supported in both modes.

```javascript
await zoomSdk.runRenderingContext({ view: 'immersive', defaultCutout: 'person' });
await zoomSdk.runRenderingContext({ view: 'camera' });
```